**Is the browser mode view-only?**

*My understanding is that `ant beta:sessions connect` is interactive in the terminal and `--web` is only for looking. Correct?*

No, you can steer a Claude Managed Agents session from either mode. Both let you send messages, interrupt the agent, and allow or deny tool calls. They differ in where the view appears. By default the command draws its view in your terminal, which has to be an interactive one. With `--web`, it opens the Claude Console's session viewer in your browser instead.

```bash
# Terminal view (default)
ant beta:sessions connect sesn_011CZkZAtmR3yMPDzynEDxu7

# Console session viewer in the browser
ant beta:sessions connect sesn_011CZkZAtmR3yMPDzynEDxu7 --web
```

The command needs `ant` CLI version 1.32.0 or later in both modes.